**Decision guide: repair, correct, or renew a Claude Enterprise MCP tunnel**

Work on an existing MCP tunnel in Claude Enterprise falls into several kinds, and naming the kind points to the right remedy. The cases below assume that the setup component of the tunnel stack creates the certificates. A deployment that supplies its own certificates needs no setup token, and its upkeep differs.

*Setup saved the wrong domain or the wrong ID.* This case calls for a correction. The value that setup stored can be changed to the right one.

*The tunnel has no room for another certificate authority.* A certificate authority (CA) signs the server certificate that identifies your proxy to Anthropic, and a tunnel can hold 2 of them. Every CA certificate that isn't revoked counts, including an expired one. At the maximum, claude.ai shows "Limit of 2 certificates reached", or setup fails. Revoking a CA that is unused is one of the setup repairs, and a revoked CA no longer counts toward the two.

*Setup has to be repeated.* Running setup again is also a setup repair. The setup component adds, views, and revokes the tunnel's CAs with a setup token, which lasts 1 or 7 days and works for a single tunnel. An Owner or Primary Owner creates that token in claude.ai and revokes it after setup, and a running install doesn't need it.

*A credential has expired.* This case is a matter of renewal. Requests fail once the connect token, the server certificate, or the CA expires. A server certificate lasts 90 days, and a CA lasts 5 years. A connect token, which lets a tunnel client connect to the tunnel and receive its requests, lasts 90, 180, or 365 days.